**Q: I've already got the advisor list for Claude Sonnet 5 in code. Can I build the Opus 4.6 and Sonnet 4.6 lists from it?**

Yes, by adding one ID at each step. In the advisor tool (beta), Claude Sonnet 5 and Claude Haiku 5.5 executors (top-level models) share 15 advisors: Mythos and Fable 5.2, 5.1 and 5, Opus 5.6, 5.5, 5, 4.8 and 4.7, Sonnet 5.6, 5.5 and 5, and Haiku 5.5.

A Claude Opus 4.6 executor accepts all 15, `claude-haiku-5-5` and `claude-sonnet-5` included, and adds `claude-opus-4-6` for 16. A Claude Sonnet 4.6 executor accepts those 16 and adds `claude-sonnet-4-6` for 17. Keep that last ID off the Opus 4.6 list, since Sonnet 4.6 cannot advise Opus 4.6.